**Which beta header do I need to send a 500k-token prompt to Claude Opus 4.6? And is there a surcharge?**

No header is needed, and standard pricing applies. The 1M token context window left beta for Claude Opus 4.6 and Claude Sonnet 4.6 on March 13, 2026. On those two models, requests over 200k tokens work automatically, so your 500k-token prompt fits within the window with no opt-in.

That change covered Claude Opus 4.6 and Claude Sonnet 4.6. Claude Sonnet 4.5 and Claude Sonnet 4 stayed on the 1M beta at that time, and their beta was retired on April 30, 2026.